**Web redirect and In-Client OAuth for Zoom Apps**

Web redirect and In-Client OAuth are the two authorization approaches compared in the `zoom-apps-sdk` skill of the partner-built Zoom plugin in Anthropic's `knowledge-work-plugins` repository. Web redirect opens a browser and then redirects back, and the plugin assigns it to the initial install from the Marketplace. In-Client OAuth shows a popup inside Zoom and involves no redirect. The plugin's example recommends it for subsequent authorizations and labels it the best UX.